At a coding bootcamp, a teaching assistant starts Claude Code with the `--restricted` flag on the classroom machines. One student tries to change how permissions are handled, another tries to send work off to the cloud, and both get errors.

Both failures are limits of Claude Code's restricted mode. It does not support the `bypassPermissions` permission mode, and asking for that mode gives:

```
Error: bypassPermissions not supported in restricted mode
```

A session started with `--restricted` also cannot create cloud sessions:

```
Cloud sessions cannot be created from a --restricted session
```

The first student has to stay with a permission mode other than `bypassPermissions` while restricted mode is on. The second needs a session that was not started with `--restricted` before creating a cloud session. The assistant can tell both that the messages describe the mode's rules.